When choosing an IAM role for a self-hosted sandbox worker on Claude Models on Google Cloud (Anthropic managed), a read-only grant will not do. The worker must poll for work with `environments.processWork` and send tool results with `sessions.update`, and neither permission is in `roles/claude.viewer`. The complete set of worker permissions comes with either of the other two predefined roles, `roles/claude.user` or `roles/claude.admin`.